**Filtering a project's BigQuery jobs**

Narrowing a listing of BigQuery jobs by state uses `stateFilter`, whose values are written in lowercase: `pending`, `running` and `done`. Creation time is handled by `minCreationTime` and `maxCreationTime`, paging by `maxResults` and `pageToken`, and `projection` accepts either `minimal` or `full`. The remaining options are `allUsers` and `parentJobId`. All eight are parameters of `GET /projects/{p}/jobs` (`{p}` being the project), which the bigquery-api skill in Anthropic's claude-tag-plugins repository identifies as `jobs.list`.